**The `actor` field of a compliance review item**

`actor` names who a message is attributed to in an item returned by `GET /v1/compliance/review/items/{item_id}`, the Claude API's beta Compliance API endpoint for flagged messages. It is null when no sender was recorded. Its `type` can be `user_actor` (with `user_id` and `email_address`), `api_actor` (with `api_key_id`, used when no user or service account is attributed), `service_account_actor` (with `service_account_id`, `svac_...`) or `federated_actor`. New types can appear, so accept unknown ones.

```json
"actor": {
  "email_address": "email_address",
  "type": "user_actor",
  "user_id": "user_id"
}
```